**My older integration keys chats on `organization_id` from the Compliance API. Now I notice `organization_uuid` sitting next to it. Which one should I use?**

Prefer `organization_uuid`. In the response of `GET /v1/compliance/apps/chats`, both fields identify the organization that a chat belongs to, but `organization_id` is deprecated. The two values look different:

```json
"organization_id": "org_abc123",
"organization_uuid": "abcdef01-2345-6789-abcd-ef0123456789"
```

The deprecated field holds an ID such as `org_abc123`, while `organization_uuid` holds the organization's UUID. The `organization_ids[]` query filter on this endpoint accepts either an `org_...` value or an organization UUID, so a stored UUID also works for filtering chats.